**Could a timestamp be killing my cache reads?**

*Long shot, but: `cache_read_input_tokens` is 0 on every repeat call. Claude API, TypeScript SDK. My system prompt is built like this:*

```typescript
system: `Request time: ${Date.now()}. You are an expert on this large document...`,
```

Yes, `Date.now()` in the system prompt is a typical culprit. Prompt caching in the Claude API is a prefix match, and any byte change in the prefix invalidates everything after it. When `response.usage.cache_read_input_tokens` stays zero across repeated requests that should share an identical prefix, a silent invalidator is at work, meaning something changes the prefix unnoticed.

Take the timestamp out of the system prompt. If reads stay at zero, look for the other usual causes: a UUID in the system prompt, non-deterministic key ordering, or a tool set that varies between requests.